**Vaults in Claude Managed Agents, using the Go SDK**

An agent in Claude Managed Agents names the MCP servers it uses by name and URL, but it carries no authentication for them. The secrets live in a vault, a container of credentials for MCP servers. A session connects the two by listing the vaults it should use.

The Go SDK (`github.com/anthropics/anthropic-sdk-go/v2`) exposes vaults under `client.Beta.Vaults`. Creating one takes a display name and, in this example, metadata:

```go
vault, err := client.Beta.Vaults.New(ctx, anthropic.BetaVaultNewParams{
    DisplayName: "Alice",
    Metadata:    map[string]string{"external_user_id": "usr_abc123"},
})
if err != nil {
    panic(err)
}
```

`DisplayName` here is an ordinary Go string with no wrapper. `Metadata` maps strings to strings, and an entry such as `external_user_id` links the vault to a user in your own system.

A new vault receives credentials through `client.Beta.Vaults.Credentials.New`, which takes `vault.ID` as its positional argument after the context. The params value is an `anthropic.BetaVaultCredentialNewParams`, with `DisplayName` wrapped as `anthropic.String("Alice's Slack")` and `Auth` set to an `anthropic.BetaVaultCredentialNewParamsAuthUnion` whose `OfMCPOAuth` variant describes an OAuth credential.

To make those credentials available, pass the vault's ID when the session starts. The field is `VaultIDs` on `anthropic.BetaSessionNewParams`, written as `VaultIDs: []string{vault.ID}`. It is a slice, so a session can attach one vault or several.

The lifecycle closes with archiving. The call takes the vault ID and an empty params struct:

```go
_, err = client.Beta.Vaults.Archive(ctx, vault.ID, anthropic.BetaVaultArchiveParams{})
if err != nil {
    panic(err)
}
```